**What can I send in the body when updating an RBAC group?**

I saw `role_ids` in a Claude API response for a group, so I'm guessing the update call lets me set those too? And is there a limit on how long a name can be?

**Answer:** The body of Update RBAC Group (`POST /v1/organizations/rbac_groups/{rbac_group_id}`) has a single parameter, `name`, and `role_ids` isn't accepted as a body parameter there. `name` holds the group's name and is optional; its type is string or null. A string must have a length of at least 1 and at most 255.

```json
{"name": "Engineering"}
```

The endpoint is for Claude Enterprise organizations only and can't modify groups provisioned by an identity provider (source type `"scim"`).